**Hearing about a run that starts and then fails**

A scheduled run in Claude Code on the web can begin and then fail, and version 2.1.353 (December 18, 2026) made it possible to be told about that. Usage limits were excluded. Repeated failures usually produced a single notice until some run succeeded again. The improvement was made to scheduled task notifications.